**I exported `ANTHROPIC_BEDROCK_SERVICE_TIER=flex`, so every request Claude Code makes to AWS now uses that tier, correct?**

Not every request. Claude Code sends the value as the `X-Amzn-Bedrock-Service-Tier` header on Amazon Bedrock Invoke API requests from a session that has the variable. Its model access checks are the exception and go out without the header.

Two routes ignore the setting entirely. `ANTHROPIC_BEDROCK_SERVICE_TIER` has no effect on requests to the Mantle endpoint, the Bedrock endpoint that serves Claude in the native Anthropic API shape, and no effect on requests sent through a Claude apps gateway. Availability of the tiers (`default`, `flex`, and `priority`) also varies by model and region.